`oauth-wag+jwt` is the required `typ` header value of a workload authorization grant, the short-lived JWT that identifies an agent in Claude Managed Agents (beta, by request). A decoded header looks like this:

```json
{
  "alg": "ES256",
  "typ": "oauth-wag+jwt",
  "kid": "key-..."
}
```

Check `aud` too. It must be exactly your server's issuer, the URL that identifies your authorization server, given as a string or as the only item in an array.